Turning a disabled Claude Compliance API key on again starts with identifying its kind. If the parent organization uses Centralized Management and the key works across all organizations, the job belongs to a parent organization owner, who uses `admin.claude.com/api-keys`. Otherwise the prefix points the way. A Compliance Access Key (`sk-ant-api01-...`) is re-enabled in claude.ai at `claude.ai/admin-settings/api-access`, labeled **API** under **Organization settings**. A Console Admin API key (`sk-ant-admin01-...`) is re-enabled in the Claude Console at `platform.claude.com/keys/admin-keys`, the Admin keys page.